Priya, a graduate student, is working on a laptop where the Claude Desktop app is closed. She has a long journal article open in Chrome and has been pasting paragraphs into a chat one by one to get a summary.

The Claude in Chrome side panel removes that step. Clicking the Claude icon in the Chrome toolbar opens the panel and starts a Claude Cowork session directly, and there Claude can read the tab she is on without the desktop app. The limit appears if she next asks Claude to click through other sites for related papers. Claude driving a browser as part of a Cowork task still needs the Claude Desktop app open. The side panel is available on all paid plans; on Enterprise plans, an owner must enable Claude in Chrome and Cowork in the cloud.